# How to call Claude Opus 5.5 on Amazon Bedrock from Java

Claude in Amazon Bedrock serves the Messages API on the `bedrock-mantle` endpoint. In the Java SDK, you keep the usual client builder and attach a backend made for that endpoint.

1. Add both `com.anthropic:anthropic-java:3.27.0` and `com.anthropic:anthropic-java-bedrock:3.27.0` to the build.
2. Check access. Claude Opus 5.5 is served on `bedrock-mantle` but is not listed as open to all Amazon Bedrock customers. Bedrock sets criteria for each model, and you can view them under Amazon Bedrock model access in the AWS console. Claude Opus 5, Claude Sonnet 5.5 and Claude Haiku 5.5 need the same check.
3. Set `AWS_REGION`. The Java SDK reads the environment only when you call `BedrockMantleBackend.fromEnv()`.
4. Send the request. Model IDs on this endpoint begin with the provider prefix `anthropic.`, so Claude Opus 5.5 is `anthropic.claude-opus-5-5`.

```java
import com.anthropic.bedrock.backends.BedrockMantleBackend;
import com.anthropic.client.AnthropicClient;
import com.anthropic.client.okhttp.AnthropicOkHttpClient;
import com.anthropic.models.messages.ContentBlock;
import com.anthropic.models.messages.Message;
import com.anthropic.models.messages.MessageCreateParams;

void main() {
    AnthropicClient client = AnthropicOkHttpClient.builder()
        .backend(BedrockMantleBackend.fromEnv())
        .build();

    Message message = client.messages().create(
        MessageCreateParams.builder()
            .model("anthropic.claude-opus-5-5")
            .maxTokens(1024)
            .addUserMessage("Hello, Claude")
            .build()
    );

    message.content().stream()
        .filter(ContentBlock::isText)
        .findFirst()
        .ifPresent(block -> IO.println(block.asText().text()));
}
```

The `.backend(...)` line matters if your requests use SigV4, the AWS request-signing scheme. Without `BedrockMantleBackend`, a standard Java client aimed at `bedrock-mantle` can authenticate only with a bearer token. The stream at the end prints the first text block of the reply.